Mei wrote a Claude Code plugin whose hook works on her machine, yet a colleague reports that it fails on his. His plugin folder has a space in its path. He also has several plugins installed and wants to be sure which one is at fault.

Claude Code 2.1.281 addressed both questions. Errors from a failed plugin hook now name the offending plugin, so the colleague can read the name in the message. For Mei, `claude plugin validate` gained a warning for a shell-form hook that leaves `${CLAUDE_PLUGIN_ROOT}` unquoted. An unquoted reference breaks on plugin paths with spaces, which explains why her colleague saw the failure. She runs the validator, finds the warning, and wraps the variable in quotes in her hook command:

```bash
"${CLAUDE_PLUGIN_ROOT}"
```